**Q: Every `agent.thinking` event we log from our Claude Managed Agents session arrives without any reasoning in it. I assumed `display` was defaulting to `"omitted"`, so how do I flip it to `"summarized"` and get the text?**

The missing text isn't a setting you've overlooked. In a Claude Managed Agents session, `agent.thinking` is a progress signal, and it carries no thinking text at all.

`display` belongs to the `thinking` request field on the Messages API, where `"omitted"` keeps thinking text out of responses. A Managed Agents agent has no `thinking` field, because the platform sets the thinking configuration, so there is no `display` value for you to switch.

Treat the event as a sign that the session is making progress, for example by logging that it occurred, and drop any code that tries to read reasoning from it.